`always_ask` and `auto` are the two permission policies in Claude Managed Agents (beta in the SDKs' namespace) that can leave a tool call waiting for the client. A tool governed by `always_ask` yields tool-use events with the evaluated permission `ask`. Under `auto`, an event gets `ask` when the policy made no determination for that particular call. The PHP SDK surfaces the result as `$event->evaluatedPermission`, and in both cases the call stays paused for the application's allow or deny.